REST API → Webhooks is one of three skill chains, meaning combinations of Zoom API calls and Zoom webhooks, listed in the webhooks subscriptions reference of the Zoom plugin in Anthropic's `knowledge-work-plugins` repository. Its pattern is "Create meeting, subscribe to events": the integration makes a meeting through the REST API and subscribes to webhook events. The use case that the reference gives for this chain is tracking the meeting lifecycle.